Thirty Zoom APIs that change webinars, such as Create a webinar, Add panelists and Delete a webinar poll, are listed identically under two classic OAuth scopes, and not one of the thirty is a Get or List call. The scope worded "View and manage your webinars" is `webinar:write`; the one worded "View and manage all user Webinars" is `webinar:write:admin`. This is how the oauth skill of the partner-built Zoom plugin, in Anthropic's knowledge-work-plugins repository, records them.